# Getting content out of a PDF

A PDF can hold ordinary text, tables, embedded images or scanned pages, and the `pdf` skill in the research-agent demo of the anthropics/claude-agent-sdk-demos repository assigns a tool to each kind of content.

For text and tables, the skill's quick reference table gives the same answer twice: pdfplumber is the best tool. A page object supplies its text through `page.extract_text()` and its tables through `page.extract_tables()`.

```python
import pdfplumber

with pdfplumber.open("document.pdf") as pdf:
    for page in pdf.pages:
        text = page.extract_text()
        tables = page.extract_tables()
```

Scanned documents take a different path, through OCR (optical character recognition). The PDF is first turned into page images by `convert_from_path` from the `pdf2image` package, and `pytesseract.image_to_string` then reads the text of each image. Both packages are required, and `pip install pytesseract pdf2image` installs them.

```python
import pytesseract
from pdf2image import convert_from_path

images = convert_from_path('scanned.pdf')

text = ""
for i, image in enumerate(images):
    text += f"Page {i+1}:\n"
    text += pytesseract.image_to_string(image)
    text += "\n\n"
```

When the goal is the pictures inside a document, the skill turns to `pdfimages`, a command-line program from poppler-utils:

```bash
pdfimages -j input.pdf output_prefix
```

That command extracts all of the images and saves them as a numbered series that begins `output_prefix-000.jpg`, `output_prefix-001.jpg`.

Some topics lie outside the skill's main guide. For troubleshooting guides, for advanced usage of pypdfium2 and for JavaScript libraries (pdf-lib), the skill directs its reader to a companion file, reference.md.